**Q: We're on Claude Platform on AWS. I copied a curl command that lists skills from `api.anthropic.com` with a bearer token. Does it carry over unchanged?**

The AWS request looks different. It goes to a regional `aws-external-anthropic` host and is signed with SigV4, the AWS request-signing scheme, using your AWS credentials:

```bash
curl https://aws-external-anthropic.$AWS_REGION.api.aws/v1/skills \
    -H 'anthropic-version: 2026-10-21' \
    --aws-sigv4 "aws:amz:$AWS_REGION:aws-external-anthropic" \
    --user "$AWS_ACCESS_KEY_ID:$AWS_SECRET_ACCESS_KEY" \
    -H "x-amz-security-token: $AWS_SESSION_TOKEN" \
    -H "anthropic-workspace-id: $ANTHROPIC_AWS_WORKSPACE_ID"
```

The List Skills path is still `/v1/skills`. The region appears twice, in the hostname and in the `--aws-sigv4` string. The access key ID and secret key go in `--user`, the session token goes in `x-amz-security-token`, and the workspace ID goes in the `anthropic-workspace-id` header.